A developer of a Claude-based recruiting assistant is writing a one-page summary of a customer's Amazon S3 setup. His draft says that Anthropic can never write onto an existing name in any review prefix, and he checks the claim before sending it.

The claim is too broad for the review role, `anthropic-efs-${RoleDigest}-review`, in the Enterprise Frontier Safeguards (EFS) customer-held bucket template. One rule covers all of its writes: each must use SSE-KMS (`s3:x-amz-server-side-encryption: aws:kms`, server-side encryption with a KMS key) and name the CloudFormation stack's key.

The rule on taken names is narrower. Writes to `review-summaries/` and `review-notices/` must also carry `If-None-Match`, the header that makes S3 refuse a write onto an existing name:

```yaml
"Null":
  s3:if-none-match: "false"
```

The statement for `review-cases/` has no such condition. His corrected summary lists encryption for all three prefixes and `If-None-Match` for summaries and notices only.